**From a written idea to something engineers can build**

Sofia, a product manager for a booking app, usually explains new screens with boxes drawn in a document, then emails screenshots marked up with arrows when she wants changes.

Claude Design, available on Free, Pro, Max, Ultra, Team, and Enterprise plans, covers that whole loop. Sofia describes a UI and gets a working interactive prototype. When the date picker needs to move, she annotates the design with an inline comment directly on the canvas and asks Claude to implement the change. For the feature's launch, she can also design a microsite or landing page as a polished single-page site.

Once the team agrees on the design, she hands it off to engineering by exporting the design intent for use with Claude Code or the team's existing development workflow.